A mark that may not be in use presents a problem as its §8 declaration nears, since the ip-legal portfolio skill states that the §8 requires use. The skill names two routes for that mark: a use audit carried out before filing, or an excusable nonuse declaration. To find the marks affected, it looks for an approaching §8 on records set to `use_in_commerce: false` or where use is uncertain. This trademark-only test is the use-in-commerce check of `/ip-legal:portfolio --audit` in Anthropic's claude-for-legal repository.